Water-quality analyses at a public aquarium are run by Claude agents, and several are in progress when the lead developer decides that the configuration they run in should no longer be edited. For now the only safeguard is a chat message saying "please don't touch this one".

Claude Managed Agents has an operation for this: archiving. The configuration is an environment, and the analyses are sessions that use it. An archived environment is read-only, and the sessions that already exist carry on. In the Anthropic Go SDK the call takes a context, the environment ID and empty params.

```go
_, err = client.Beta.Environments.Archive(ctx, environment.ID, anthropic.BetaEnvironmentArchiveParams{})
if err != nil {
    panic(err)
}
```

Deletion would not fit here, since `client.Beta.Environments.Delete` works only when no sessions reference the environment.